Suppose an agent loop built on the Messages API passes `output_config.task_budget`, the beta setting that gives Claude an advisory token allowance, and the team now moves that agent to Claude Managed Agents. The setting has no place in the new setup, because Managed Agents does not offer task budgets. To keep a cap on what the agent spends after the move, the team turns to the Managed Agents feature named session budgets.